**Q: I've written plenty of Python, so for my agent-sdk-workshop tool I put `def send_slack_message(channel, message)` under the Agent SDK's `@tool` decorator. Is that signature fine?**

A: No, two things need to change. A function decorated with `@tool` in the Python Agent SDK must be defined with `async def`, so a plain `def` won't do. It must also take a single `dict` argument instead of one parameter per input, because the SDK passes tool inputs as one dict. You pull each value out by key:

```python
async def send_slack_message(args: dict) -> dict:
    channel = args.get("channel", "")
    message = args.get("message", "")
```

The keys `channel` and `message` match the schema given to the decorator, `{"channel": str, "message": str}`. The second argument to `args.get` supplies an empty string when a key is absent.